Developers adding desktop control to a Claude application can process each computer use tool call themselves, but that is not the suggested first step. For `computer_toolset_20260801`, the recommended start is the SDK toolsets, with a partner's integration as one way in. Two Claude SDKs, Python and TypeScript, provide this support as a computer toolset class, which is in beta.